**Error code -32021 from an MCP server**

A JSON-RPC error with code `-32021` tells a Model Context Protocol (MCP) client that the server needs capabilities the client left undeclared. The client finds them in the error's `data`, shown here as TypeScript:

```ts
data: {
  requiredCapabilities: ClientCapabilities;
};
```

SEP-2575 ("Make MCP Stateless", Final, created 2025-06-18) names the code constant `MISSING_REQUIRED_CLIENT_CAPABILITY` and the error type `MissingRequiredClientCapabilityError`. Over HTTP it arrives with status `400 Bad Request`. Since the SEP omits changes made after finalization, the current specification decides what applies now.